**Changing how much of a file Claude Code reads**

Marisol, a bioinformatics researcher, works with long generated configuration files. Claude Code runs into a size limit when reading them, so she has been splitting each file into pieces with a script and feeding them in one by one.

The limit she meets is the file read token limit, a cap counted in tokens, the units in which a model measures text. Claude Code 2.1.0 (January 7, 2026) added the environment variable `CLAUDE_CODE_FILE_READ_MAX_OUTPUT_TOKENS` to override the default for that limit.

Marisol sets `CLAUDE_CODE_FILE_READ_MAX_OUTPUT_TOKENS` to the token limit she wants in the environment where she starts Claude Code, then asks Claude to read the original file. The default applies wherever the variable is not set, so she adds it on the lab's shared server as well as on her laptop. Both need version 2.1.0 or later.